A drywall estimator spends hours with blueprint files before every bid and wants to know whether another contractor has used AI for this, and what went wrong when they did.

Lina Ochman's September 10, 2026 article on Anthropic's Claude SMB Tour describes one such case. Tony Severino, a Chicago-area painting contractor who has run his own firm since 1984, has Claude read PDF blueprints floor by floor to help him prepare bids. On an early bid, he caught Claude using a floor-area multiplier instead of real wall measurements. Since then he asks Claude to "show me your work." Ochman gave his habit as an example of the approach that resonated with owners: treating Claude like a new employee at first and building trust in its abilities over time.